"What exactly will Anthropic be sending us, and is there a spec for it?" asks a backend developer at a music-licensing catalog. She has to parse agent credentials, and her only sample is a token from Claude Tag, which fails her new validator.

For Claude Managed Agents, the credential is a workload authorization grant, a feature in beta and available by request. A grant is a short-lived JSON Web Token (JWT) that says which agent is calling and which organization it belongs to. Its format is based on the Workload Authorization Grant draft specification at https://datatracker.ietf.org/doc/draft-carleton-workload-authz-grant/.

Her sample fails for a good reason. Claude Tag's tokens use a different format and don't pass the checks for Managed Agents grants. Accepting them is separate work, described at https://claude.com/docs/claude-tag/admins/federated-access/authorization-server.